**What to rely on when the Zoom quickstart cannot be reached**

In an environment with restricted DNS or network access, an attempt to verify the Zoom React Native Video SDK quickstart directly and remotely may fail. The suggested baseline is the local package together with the crawled docs and reference pages, with the quickstart check done once the network is available. This guidance comes from the React Native Video SDK troubleshooting notes of the partner-built Zoom plugin in anthropics/knowledge-work-plugins, under the heading "External quickstart verification constraint."